# Analytics endpoints in the Claude Platform Organization API

The Organization API of the Claude Platform reports usage through seven `GET` endpoints under `/v1/organizations/analytics/`. They differ in the period they cover and in how they divide the activity.

One of them covers a date range. Get Activity Summaries, at `GET /v1/organizations/analytics/summaries`, returns activity summaries for the organization as a whole. The other six each report on a single given day.

Four of the daily endpoints use cursor-based pagination:

| Operation | Path | What it returns for the day |
|---|---|---|
| List User Activity | `/v1/organizations/analytics/users` | Per-user activity |
| Get Chat Project Usage | `/v1/organizations/analytics/apps/chat/projects` | Per-project activity |
| Get Connector Usage | `/v1/organizations/analytics/connectors` | Per-connector usage |
| Get Skill Usage | `/v1/organizations/analytics/skills` | Per-skill usage |

The chat project path is the longest of the group, because it sits under `apps/chat/` instead of directly under `analytics/`.

Two daily endpoints remain. Get Plugin Usage, at `GET /v1/organizations/analytics/plugins`, is paginated and reports two kinds of usage for each plugin: installs and invocations. Get Artifact Activity, at `GET /v1/organizations/analytics/artifacts`, reports the creation of artifacts on the given day and breaks that activity out by MIME type.

The period therefore decides the starting point. A question about the whole organization over a span of dates goes to `summaries`. A question about particular users, chat projects, connectors, skills, plugins or artifact types goes to the matching daily endpoint, one day at a time.